`GET /v1/organizations/analytics/usage_report`, the legacy Claude API token usage report for Claude Enterprise organizations (API key scope `read:analytics`), returns values that can be revised after they first appear. Changes come from late events arriving and from reconciliation runs. Revisions can continue until about 7 days after the end of the calendar month in which the usage falls. Values for October 1, for example, can change until about November 7.